For Claude Mythos Preview, task budget support has a single listing: the Claude API. A task budget is a beta Messages API setting that gives the model an advisory token allowance for a full agentic loop. Claude Platform on AWS leaves Claude Mythos Preview off its list for this feature. So do Claude Models on Google Cloud, whether Anthropic managed or Google managed, and Microsoft Foundry, whether hosted on Anthropic or on Azure.